**You received Claude as a gift: what to click**

When someone has sent you a paid Claude plan as a present, the message or link you received is the starting point. Open it and look for the words "Redeem your gift." After clicking them, log in to your existing Claude account, or make a new account if you don't have one, then confirm. That confirmation is the last step in redeeming a Claude gift subscription, a process that takes place on the web.